**How to add a bar subject with `/law-student:customize`**

These steps apply to the law-student plugin in Anthropic's claude-for-legal repository, for a student who already has a study profile.

1. Run `/law-student:customize`. The skill directs Claude to read your config and then show the profile in groups, each with a one-line summary of its current value.
2. Find the relevant group. Bar prep covers which exam you are taking (UBE or state), the subjects in rotation, weak-subject flagging and MBE vs. essay cadence. Related items sit elsewhere. Seed materials holds casebook paths, prior outlines, graded essays, old exams, MBE sets, syllabi and papers. Study workflow holds session length, the flashcard Leitner bucket schedule, exam forecast cadence and cold-call prep timing.
3. Answer the prompt: "What would you like to adjust? Pick a section, or describe the change in your own words."
4. Give the new subject. Claude is to show the current value, ask for the new one and explain the downstream effect. For a bar subject, `/bar-prep-questions` will include it in rotation and will weight it higher if you mark it weak.
5. Confirm, after which Claude writes the change to the config.
6. Read the closing message, which says that your next output will reflect the change and that you can run the command anytime.

The same sequence handles other edits. If you move your learning style from Socratic to summary-first, the downstream note is that `/socratic-drill` will stop asking you to answer first. It will present the rule and an example, then quiz you on application.